The person who maintains a company's design system suspects that the buttons built in code no longer match the ones the designers drew, and he wants help finding and correcting the differences. His team designs in Sketch. According to the Sketch listing on the Claude marketplace, Sketch's MCP server lets users explore designs and Libraries with Claude, compare code to components in Sketch and fix inconsistencies. The MCP server is built in to the Sketch Mac app and runs locally with any open document. To use it, he makes sure Sketch is running, opens the relevant document, presses S for the command bar, types "MCP" and selects "Start MCP Server". He can then work through the comparison with Claude.